Who manages the offering matters when Claude is used on Google Cloud and the question is whether Anthropic staff views get recorded. With Claude Models on Google Cloud (Anthropic managed), recording can start automatically, workspace by workspace, after certain steps by organizations that have Enterprise Frontier Safeguards or Enterprise Data Controls. With Claude Models on Google Cloud (Google managed), the partner operates the platform, which puts it in the same excluded group as Amazon Bedrock. The feature drawing this line is Access Transparency.